A sales operations analyst named Bea uses Claude only in her browser and now wants to build a plugin, a package that brings her team's workflow into Claude. She wonders how to check her work, and whether her colleagues will need a terminal too.

Most of the tooling for building and checking a plugin lives in Claude Code, Anthropic's command-line coding tool. It validates the plugin folder, runs evals, and loads a plugin from a local folder so that she can try it before pushing. The matching commands are `claude plugin validate`, `claude plugin eval`, and `claude --plugin-dir`.

Bea should install Claude Code before she starts building. Her colleagues can skip it, because Claude Code isn't needed to use plugins.